When a user of an apartment-hunting app changes neighborhoods mid-search, the backend throws the whole agent job away and starts a fresh one. The developer would like to steer the running job and show progress along the way.

Claude Managed Agents (beta) provides this through the session event stream. With it, an application sends events to a session, streams the responses, and can interrupt or redirect the session while it runs. The app can therefore display output as it arrives and point the same session at the new neighborhood. In Python, events go out through `client.beta.sessions.events.send`, which takes the session ID and an `events` list.

An interrupt has one consequence to handle. A custom tool call, which the app executes itself, can close before it runs, and the app should skip any such call.